Midway through a text-only conversation on the Claude API, a user attaches the first screenshot, and the request has to write a fresh prompt cache entry. The prompt went from having no images to having one, and that change invalidates the cache wherever the image appears; dropping all images has the same effect. A different `tool_choice` value forces a new entry as well. When checking for consistency between calls, look at image usage and `tool_choice` along with `output_config.effort` and the thinking configuration.